An integration developer is writing a parser for a workshop inventory agent's results and needs to know what a placed order looks like compared with a mere suggestion.

The reorder-policy skill in Anthropic's StockPilot workshop (Code with Claude 2026) defines two forms. When Claude acts, it is told to append a JSON line to `/mnt/user/sinks/purchase_orders.jsonl`:

```json
{"sku": "SKU-0057", "supplier_id": "SUP-03", "qty": 700, "expedite": true, "reason": "below reorder point; 2.1d cover"}
```

When it only recommends, because no side effect was requested, it returns a structured `ReorderDecision`:

```json
{"sku": "...", "reorder": true, "qty": 700, "supplier_id": "SUP-03", "expedite": true, "confidence": 0.85, "notes": "..."}
```

Both share `sku`, `supplier_id`, `qty` and `expedite`. The order line adds `reason`, while the recommendation adds `reorder`, `confidence` and `notes`. Her parser should read placed orders from the file and recommendations from the returned answer.